**Q: We plan to run Claude Commerce Agents on Managed Agents. My understanding is that our MCP server works out the customer from the authenticated request. Is that right?**

Yes. When the agents from Anthropic's anthropics/commerce-agents repository run on Managed Agents, the platform holds one credential per MCP server in a vault, and your MCP server derives the customer from the authenticated request. To carry a per-customer identity you have two options. One is a vault credential per customer session. The other is a signed claim that your gateway verifies on each request. Either way the repository's general rule still applies: no route and no tool argument ever carries a user id.